**My teammate paused a misbehaving agent before a two-week break and said its files would be waiting when we get back. Can we rely on that? This is self-hosted Claude Managed Agents.**

Not on the pause alone. A session's idle time can keep adding up while its agent is paused, and idle time is what the cleanup of `/workspace` volumes goes by. On Docker Compose the default limit is 7 days, so after two weeks the first check following an unpause can delete the volumes. On Kubernetes the count restarts only if the dispatcher recorded the pause. To keep the files, have an administrator send a no-change update session request to each idle or `paused` session. Do that once the agent is `paused` and just before unpausing. You can also copy the files out.